Resilience is a requirement for Constrained Offerings in the Anthropic Cyber Defender Program Requirements (version 1.0, effective November 16, 2026). The customer must design and operate the offering so that its availability to Approved End Customers does not depend on uninterrupted access to a Program Model. The requirement includes failing over to a Claude model that is not a Program Model.